**A stopgap until the software request is approved**

Nadia administers Windows laptops at a consultancy. One analyst's machine lacks `ssh-keygen.exe`, so Claude Desktop can't check server keys, and approval to install Win32-OpenSSH 9.4 or later is weeks away. The laptop has Git for Windows.

Until the install, Nadia can set `sshClientPath` for the affected device to the absolute path of an `ssh.exe` that has `ssh-keygen.exe` beside it, such as the one in Git for Windows. The analyst then quits and reopens Claude Desktop.

Three cautions apply to SSH remote sessions with this workaround:

- Name another client only on devices with one user, not on devices that several users share.
- SSH connections fail on a device where the path doesn't exist.
- With `sshTransport` set to `system-openssh`, that `ssh.exe` also carries the connection and must meet the conditions for the Git for Windows client.